**Custom bubbles, font, and text size for messages**

Chat bubbles, a different font, and a different text size are available for Claude Code messages in one place: the Code tab of the Claude Desktop app, running Claude Code v2.1.329 or later. Messages stay unstyled in the terminal, in the VS Code extension, and in the mobile app. To get the custom look, write a mod, which is a plugin that runs your code in Claude Code, and have it call `$.theme.set` with a `style` object that describes the messages.